**Q: Which subjects does the NextGen Bar Exam drop, per the law-student plugin?**

According to the `bar-prep-questions` skill in the law-student plugin of Anthropic's claude-for-legal repository, the subjects no longer independently tested on the NextGen Bar Exam include Trusts & Estates, Family Law, Conflict of Laws and Secured Transactions. The skill adds a qualification: some of their underlying concepts may appear inside integrated "foundational concepts and skills" questions. They are not standalone tested subjects in the way they were on the MEE, a component of the traditional Uniform Bar Exam. The skill also tells students to verify the subject list against the current outline from the NCBE, which developed the NextGen exam.